Joost manages a group of fitness clubs and has written a pool-closing procedure in Markdown. He wants it published where staff look things up, but the folders have grown deep and he can't remember what already exists.

His clubs keep their documents in Oneteam, and Oneteam's connector in the Claude marketplace handles both parts of the problem. Claude can browse every document folder as a flat, path-labelled list, meaning all folders appear in one list with their paths shown. It can also create knowledge-base pages from Markdown or HTML, so the procedure is already in an accepted format. The connector's tools include `list_document_folders` and `create_document_page`.

Joost could ask Claude to list the folders, choose a location by reading the paths, paste his Markdown into the conversation, and ask Claude to create a knowledge-base page from it.